**Q: AI Fluency Framework is three things, right? Delegation, Description, Discernment?**

You're missing one. The AI Fluency Framework, taught in the Claude Academy course "AI Fluency: Framework Foundations", has four competencies:

1. Delegation
2. Description
3. Discernment
4. Diligence

Diligence is the final competency, and the course covers it in the lesson that follows the Description-Discernment loop exercise. Delegation concerns which tasks suit human expertise, AI capabilities, or collaboration. Description is telling Claude what you need, and Discernment is evaluating what you receive. Diligence deals with the ethical and safety side of working with AI.